**How do I tell which org setting a security posture control is actually looking at?**

Use the control's `setting_name` field. In the Compliance API response from `GET /v1/compliance/organizations/{organization_id}/security_posture`, every object in the `controls` list carries `setting_name`, which holds the `name` of the entry in the organization's effective settings that the control reads. For the single sign-on control, for instance, the example response has `"setting_name": "sso_enabled"`.

The field is typed `string or null`. A null value means that the control reads no entry from the effective settings, so code that joins controls to settings by this name has to handle null and cannot assume that every control maps to a setting.